A military history quiz generator has a unit test asserting that every discounted retry saves more than zero, and the test keeps failing in staging, where the same source text is sent over and over. The discount is fallback credit, a Claude Platform beta (`fallback-credit-2026-07-01`) in which a refusal's token lets a retry on another model pay cache read prices for previously cached tokens.

The assertion is too strict. A token can be redeemed and still produce a credit of zero, for example when the fallback model's cache already holds the prompt. Two rules define the amount: it is measured on the prompt as the fallback model counts it, and it never exceeds what the refused request read from its cache. A sound test checks that upper limit and accepts zero as a valid result.